**Reading the result after adding a workspace to a telemetry destination**

After a workspace is added to a telemetry destination's list in the Claude API, the response reports when it was added, which destination it belongs to and which workspace it is. The time is a date-time string in `created_at`. The destination appears as a `tdst_...` ID in `telemetry_destination_id`, and the workspace as a `wrkspc_...` ID in `workspace_id`. A `type` value of `"telemetry_destination_workspace"` labels the result, which is a `TelemetryDestinationWorkspace` object returned by Add a Telemetry Destination Workspace.